An engineering manager is reviewing a request from his developers, who want their AI assistant connected to the company's Harness account. Before he agrees, he has two questions: what kind of software can use the connection, and what form does the access take?

The Claude marketplace listing for the Harness MCP Server answers both. On the first question, the server is meant for MCP-compatible clients, meaning applications that support the Model Context Protocol (MCP), so the developers' assistant needs to be one of those. On the second, the listing says that the server provides access to Harness platform workflows through three kinds of things: tools, resources, and prompts, which it describes as consolidated. The manager can therefore tell his team that a client supporting MCP reaches Harness workflows by way of those tools, resources, and prompts.